**Q: I assumed tool approval in the Claude Agent SDK is strictly yes or no. Is there anything in between?**

The `canUseTool` permission callback returns only allow or deny, but an application can respond to a tool request in six ways:

- **Approve**: the tool executes as Claude requested.
- **Approve with changes**: modify the input before execution, for example to sanitize paths or add constraints.
- **Approve and remember**: echo a suggested permission rule back so that matching calls skip the prompt next time.
- **Reject**: block the tool and tell Claude why.
- **Suggest an alternative**: block the tool but guide Claude toward what the user wants instead.
- **Redirect entirely**: send Claude a completely new instruction through streaming input.

The first three use an allow result and the next two use a deny result. Redirecting uses streaming input and bypasses the current tool request.